**Q: Can the estate brief skill write up a trust amendment or fill in a new beneficiary form for me?**

No. Drafting is listed as out of scope for the estate-and-tax-brief skill in Anthropic's Claude for Financial Advisors plugin. The instruction to Claude reads: "Never draft or amend trust language, beneficiary forms, or other estate documents." The skill compares a household's estate plan against actual account titling and beneficiaries, then surfaces mismatches as prioritized flags. What Claude does produce is the meeting brief and, for your approval, draft CRM follow-up tasks. Each flagged mismatch ends by recommending that you involve the household's estate attorney before advising the client.